# Building a long-running worker that keeps its federated token fresh

A worker using Workload Identity Federation trades an identity provider's JWT, called the assertion, for a short-lived Claude API access token at `POST /v1/oauth/token`. Since that token expires, the worker exchanges repeatedly, and two design choices affect whether later exchanges succeed.

**Obtain a new assertion for every exchange.** An assertion carrying a `jti` claim can be exchanged only once. Resending it fails on the second attempt, whether the resend comes from a retry loop or from a refresh that rereads a token that has not rotated. The SDK rereads the file at `ANTHROPIC_IDENTITY_TOKEN_FILE` on each exchange, but rereading helps only if the file now holds a different JWT.

**Keep the host clock accurate.** Anthropic requires `exp` to be in the future and `nbf` and `iat` to be in the past, within a 30-second skew window. Clock drift on the workload host can therefore get an otherwise valid token rejected.

**Do not branch on the error message.** Both failures return `401` `authentication_error` with the text `Authentication failed`. The message is intentionally opaque and identical for every assertion denial, so the worker cannot tell a replay from a timing problem by parsing it.

**Point operators to the Claude Console.** The authentication history page at https://platform.claude.com/keys/workload-identity?tab=history holds the deny reason. For recent attempts it lists the issuer and rule that were evaluated, the claims that were inspected, and the step that failed. A replayed assertion appears there as `jti_reused`. Linking this page from the worker's alerts usually spares the operator from decoding the JWT by hand.